**Q: I do derivatives and rates valuation. What can the server behind the LSEG Financial Analytics Plugin price or supply for that kind of work?**

The plugin connects to the LFA MCP Server, and six of that server's domains cover pricing, curves and volatility:

- **Bond Pricing** values bonds and bond futures.
- **FX Pricing** provides spot and forward rates.
- **Curves** provides interest rate, credit, inflation and FX forward curves.
- **Swaps** prices interest rate swaps.
- **Options** values options with full Greeks.
- **Volatility** provides FX and equity implied volatility surfaces.

The plugin is partner-built and lives in Anthropic's anthropics/financial-services repository.